Running in the background became the default for forked skills on July 22, 2026, when Claude Code 2.1.218 shipped. A forked skill is one that declares `context: fork`. An author who did not want a particular skill to run in the background could exempt that one skill from the new default by setting `background: false`.